The Manual mode review of shell commands, present in Claude Desktop 19.39161.1 or later, has the inference provider check Claude's shell commands and the sub-agents it starts in Claude tab sessions. Every request of such a session describes the session to the provider, including details such as folder paths and a user name. For Claude Desktop on 3P connected to Claude Models on Google Cloud (Anthropic managed), Anthropic operates the provider, and users' conversations are sent to Anthropic.